A two-person team maintains a lecture-notes summarizer written a while back. Each of its upload and list calls to Claude still carries an old opt-in header, and with exam season close they worry the integration will break unless they rewrite it now.

They can wait. The Files API on Claude Platform is out of beta and needs no beta header, but migrating off this one is optional:

```
anthropic-beta: files-api-2025-04-14
```

Requests that send it keep working and keep returning the beta response shapes, so the summarizer runs as before until the team changes it. New code can simply leave the header out. Removing it from existing calls switches them to the current shapes, including different list pagination, so that change is best made together with updates to the code that parses responses.